The initiating coverage research Skill and the Discounted Cash Flow (DCF) modeling Skill, two of the six Claude for Financial Services Skills, can be used in sequence. The research Skill comes first to initiate coverage on a company, covering business model analysis, competitive positioning and financial performance review. The DCF Skill follows for valuation, building a model with weighted average cost of capital (WACC) calculations, scenario toggles and sensitivity tables. Both are part of a research preview that Claude for Financial Services users reach by signing up on a waitlist.